**Q: I want Claude to reason about what a tool returned before choosing its next call. Is there a feature for that, and do I have to switch it on?**

The Claude API feature is interleaved thinking. It lets Claude think between tool calls, and that includes thinking after it receives tool results. Whether you get it depends on how the request uses thinking. With adaptive thinking, where Claude determines its thinking allocation dynamically, interleaving is automatic and needs no extra step. With manual extended thinking, support varies by model, so check your specific model before relying on it. When interleaved thinking isn't enabled, Claude answers tool results with text only and next thinks after a new `user` message.